Transactional practices, according to Anthropic's guide "Claude for the legal industry," can use Claude to compress diligence cycles and improve coverage. The guide's illustrative list has five items: M&A (mergers and acquisitions) diligence document review and summary memos; pitch book preparation and competitive analysis; comparable transaction analysis; CIM (confidential information memorandum) and offering document drafting; and closing checklist tracking.